**A new top-level `output_config.effort` on the next request**

Top-level `output_config.effort` covers an entire Claude Messages API request, so giving it another value on the following request moves that part of the conversation to the new level. The setting also shapes the rendered prompt, which means the switch can invalidate some or all of the prefixes cached earlier. In this Python SDK snippet, `messages` holds a conversation whose previous requests ran at `medium`:

```python
response = client.messages.create(
    model="claude-opus-5-6",
    max_tokens=4096,
    messages=messages,
    output_config={"effort": "high"},
)
```